A university lab scores essay feedback with a nightly script, and a spin-off tutoring site shares the same config file. Both began failing in August 2026, although no code changed. The config pins `claude-opus-4-1-20250805`.

That ID belongs to Claude Opus 4.1, which was retired on August 5, 2026. All requests to it on the Claude API return an error, so retrying does not help.

The recommended upgrade was Claude Opus 5. For the tutoring site, the fix is to replace the model ID with `claude-opus-5`. The lab has a second route if its study depends on the older model: researchers can request ongoing access to Claude Opus 4.1 through the External Researcher Access Program.